A wedding-planning assistant has two moving parts: quick chat requests that use Claude's advisor tool, and long vendor-research sessions in Claude Managed Agents. The developer estimates the advisor's token use in a spreadsheet because the traces she set up months ago didn't show it.

API tracing, which exports spans for Claude API activity to an OpenTelemetry destination, widened its coverage on December 16, 2026. Each call that the advisor tool makes to its model got an `anthropic.model_request` span, and that span holds the advisor's model and token usage. Summing usage over those spans replaces the estimate.

On the same date, compactions in Managed Agents sessions became covered too. A compaction's model and token usage sit on the spans for its model requests, so any query that reads them from the `anthropic.compaction` span needs updating.